The HubSpot Sales plugin for Claude helps users prepare for any call with full CRM context, where CRM (customer relationship management) refers to the records held in HubSpot. It also helps them draft personalised follow-ups that are grounded in deal history. The plugin's marketplace listing names these two workflows call prep and follow-up drafting, and both run directly from Claude.